**Q: Our MCP integration already uses an interactive authorization flow. Would the client credentials proposal have broken it?**

No. SEP-1046, the Model Context Protocol (MCP) proposal created on 2025-07-23, described itself as fully backward compatible. It introduced the OAuth client credentials flow as a new authorization flow for machine-to-machine scenarios, where no end user is available, and it did not alter the existing MCP authorization flows. An integration built on one of those existing flows was therefore not changed by this proposal. That statement covers SEP-1046 only: it is a Final historical record, and any protocol changes made afterward appear in the current MCP specification and its changelog.